**Decision guide: which Datadog endpoint finds what you need**

The choices below come from the Datadog REST API reference in the datadog-api skill of Anthropic's claude-tag-plugins repository.

**Looking for monitors?**
- For a filtered list, use `GET /api/v1/monitor`. Its params are `monitor_tags`, `tags`, `name`, `with_downtimes`, `page`, `page_size` and `group_states` (`all`, `alert`, `warn` or `no data`).
- With a known ID, use `GET /api/v1/monitor/{id}`.
- For faceted search such as `status:alert team:foo`, use `GET /api/v1/monitor/search`, which returns `monitors[]` and `metadata`.
- When the unit of interest is the alert group, use `GET /api/v1/monitor/groups/search`.

**Looking for raw logs?**
- To send a JSON body, use `POST /api/v2/logs/events/search`. Its `filter` holds `query`, `from`, `to` and `indexes`, `sort` can be `-timestamp`, and `page` holds `limit` and `cursor`.
- To keep everything in the URL, use `GET /api/v2/logs/events`, the same search with params like `filter[query]` and `page[cursor]`.
- To see the indexes with their retention and filters, use `GET /api/v1/logs/config/indexes`.

**Looking for metrics?**
- Actively reporting names come from `GET /api/v1/metrics`, with `from` in unix seconds.
- Tag-configured or queryable metrics come from `GET /api/v2/metrics`, with `filter[configured]`, `filter[tags_configured]`, `filter[queried]` or `window[seconds]`.
- Configured tags come from `GET /api/v2/metrics/{name}/tags`, and all actively reporting tag keys and values from `GET /api/v2/metrics/{name}/all-tags`.

**Does the chosen call have brackets in its query params?** If so, use `curl -g` or percent-encode them. The `-g` in the skill's `ddog` helper handles this.